Felix wants the region argument of his SQL tool to show up as an HTTP header for his proxy. He first tried a separate list of header mappings at the top of the tool definition and is unsure what the header would even be called.

In the Model Context Protocol (MCP), specification version 2026-07-28, the `x-mcp-header` extension goes directly inside the JSON Schema of the property to mirror. Its value becomes the `{name}` in an `Mcp-Param-{name}` header on the Streamable HTTP transport:

```json
{
  "name": "execute_sql",
  "inputSchema": {
    "type": "object",
    "properties": {
      "region": { "type": "string", "x-mcp-header": "Region" },
      "query": { "type": "string" }
    },
    "required": ["region", "query"]
  }
}
```

A call with `"region": "us-west1"` makes the client add `Mcp-Param-Region: us-west1` to the request. Since intermediaries see these headers, sensitive parameters such as passwords or tokens SHOULD NOT be marked this way.